Claude Security pull request reviews in GitHub Actions carry earlier findings forward. A finding that a previous run commented can still count, at the severity it had then, in a later run that neither reports it again nor finds it fixed. The carry-over ends when the commented lines change and their code leaves the diff. Flaws that the review's agents judge to be older than the pull request are treated differently: by themselves, they do not fail the job.